An Owner or Primary Owner in Claude Enterprise can create both tokens for an MCP tunnel, the connect token and the setup token, so stealing that person's claude.ai session gives an attacker all they need. Holding the two tokens allows adding a certificate authority (CA) under the attacker's control. Alternatively, the attacker can combine a connect token with the private key of the organization's CA or server certificate. In each case the attacker can operate a proxy trusted by Anthropic and read requests and their OAuth tokens. This is proxy impersonation, and the tunnel's TLS session offers no protection from it.